**False positives in an automated delete job**

*If a data loss prevention rule misfires and my job deletes the wrong project file through the Claude Compliance API, can I ask for a restore?*

No restore path exists. A hard-delete through the Compliance API is permanent, the content is not retained, and there is no recovery window. The caller of the `DELETE` endpoint controls it, so the safeguard belongs in your workflow.

Build the job in this order: retrieve the target content, write it to your archive, and only then call `DELETE`. The same sequence applies to any workflow that might issue a hard-delete, with data loss prevention enforcement as one example. A mistaken deletion then leaves you with an archived copy.